A test of a Claude Code mod's `tool.call` hook can send it a Bash or Read call without executing `ls` or opening a file. The test triggers each call with `$.tool.call`, giving the tool name and its input. Beforehand it registers its own `tool.call` handler that returns `{ result: 'ok' }` in Claude Code's place, which keeps the real tools from running:

```typescript
on('tool.call', () => ({ result: 'ok' }))
await $.tool.call({ tool: 'Read', file_path: 'README.md' })
await $.tool.call({ tool: 'Bash', command: 'ls' })
```